`input_session_unavailable` is what a dream reports in `error.type` when one of its input sessions was deleted after the dream was created. A dream, in research preview in Claude Managed Agents, is an asynchronous job that builds a reorganized memory store from an existing store and past sessions. The matching value for the other input is `input_memory_store_unavailable`, raised when the input store was archived or deleted. While a dream is `pending` or `running`, the 400 guard applies to archiving the dream itself and not to its stores, so both kinds of input should stay in place until the dream ends.